When one choice is wanted and the values need no separate labels, a field in a Model Context Protocol (MCP) `elicitation/create` form lists them as plain strings in a mandatory `enum` array beside `type: "string"`. The field may also carry a `title`, a `description` and a string `default`.

```json
{
  "type": "string",
  "title": "Color Selection",
  "description": "Choose your favorite color",
  "enum": ["Red", "Green", "Blue"],
  "default": "Red"
}
```

Schema version 2026-07-28 calls this shape `UntitledSingleSelectEnumSchema`.